**`setPropagators` in Anthropic Java SDK tracing setup**

`setPropagators(...)` on `OpenTelemetrySdk.builder()` registers a propagator, the OpenTelemetry component that carries trace context in request headers. The tracing setup for the Anthropic Java SDK calls it explicitly with `W3CTraceContextPropagator`. The call is included because OpenTelemetry for Java, when built in code, registers no propagator by default.

```java
OpenTelemetrySdk.builder()
    .setTracerProvider(tracerProvider)
    .setPropagators(ContextPropagators.create(W3CTraceContextPropagator.getInstance()))
    .buildAndRegisterGlobal();
```